**Briefing: Where Bulk Extraction Stops in the corporate-legal Plugin**

The ai-tool-handoff skill in Anthropic's claude-for-legal repository (corporate-legal plugin) uses Luminance or Kira for volume work while limiting what it relies on them for. Its stated view is that these tools can read 500 contracts and locate every change-of-control clause, yet are weaker at judging whether a particular provision is triggered by the deal's structure. That view shows up before, during and after the handoff.

**Before the handoff, some material is withheld.** Bespoke or heavily negotiated documents are not sent. Neither are side letters and amendments, which the skill calls context-dependent, noting that tools miss their interaction with the main agreement. A question such as "does this clause exist" suits a tool, while "what does this mean for the deal" is not handed off.

**On return, extractions can be tested against the text.** The trust level, a setting in the practice CLAUDE.md configuration file, governs how much checking occurs. At the "spot-check X%" level, X% of the flagged documents are chosen at random, and the real clause in each is compared with the tool's extraction. The batch is accepted when the error rate is low, and finding errors leads to a wider sample.

**After QA, a judgment layer follows.** For every flagged change-of-control provision, the skill asks whether this deal actually triggers it, using three lines of inquiry:

1. Is the transaction a stock sale, an asset sale or a merger? Each has different triggers.
2. How does the contract define "change of control": by majority ownership, by board control or in another way?
3. Is this type of transaction carved out?

According to the skill, "This is the part the tool can't do." The resulting analysis enters the diligence findings in house format.